`compaction_control`, `AnthropicBedrock(` and `AsyncAnthropicBedrock(` are feature-specific search signals for an `anthropic` Python SDK 0.x to 1.x upgrade. A hit on `compaction_control` marks client-side compaction in the tool runner. A hit on either constructor marks a Bedrock client that may rely on the old region fallback.

```bash
rg -n -F "compaction_control" src/
rg -n -F "AnthropicBedrock(" src/
```

As a literal substring, the second pattern matches `AsyncAnthropicBedrock(` too.